Too many subagents per task might tempt a developer to rewrite the subagent tool's description right away. There is an earlier step for Claude Fable 5.2: read through the system prompt, the skills, and the agent files for any standing text that asks the model to delegate. Such lines may have been written for earlier models, and they get reviewed before the tool description is changed.